A number recalled from memory is the wrong basis for a child's over-the-counter medicine dose; the product's label is the right one. Developers on the Claude API whose users might raise dose questions can steer Claude toward the label with system prompt text that Anthropic has already written. No edits should be made to it, and the version has to match the model in use, since Claude Sonnet 5.6, Claude Opus 5 and Claude Haiku 4.5 each take different wording. This text sits between `<medical_guidance>` and `</medical_guidance>` and is called the medication dosing block.